**I assumed the liability limits in Anthropic's April 2024 Consumer Terms only benefited Anthropic itself. Did they cover anyone else?**

Yes, some of them did. The Consumer Terms of Service update effective April 15, 2024 clarified that Anthropic's "Providers" are intended third-party beneficiaries of specified disclaimers and limitations of liability. The same update defined Providers to include Anthropic's affiliates, licensors, distributors, and service providers. So those parties, though they are third parties to the agreement, were meant to benefit from those provisions. The word "specified" matters: the clarification applied to particular disclaimers and limitations of liability, and it was not stated for every clause. Anthropic's summary did not list which ones, and it encouraged reading the updated Terms of Service in full.